An events coordinator wants an AI helper shaped to her team's own routine, and she would like colleagues to find it where they already track tasks. On monday.com, the capability for this is monday Agents. Teams build custom agents using prompts and can choose Claude as the agent's model. The monday platform then gives the agent a name, a face, and a place on the board, where anyone can assign it work. monday Agents is one of four ways customers run Claude inside monday, as described on claude.com in August 2026. In that article's marketing example, a Strategist Agent built this way turns a team's raw input into a structured brief.